The clinical-trial-protocol-skill, published in the anthropics/life-sciences GitHub repository, generates clinical trial protocols for medical devices or drugs, and its disclaimer names two things that the generated protocol cannot replace. One is professional biostatistician review. The other is an FDA Pre-Submission meeting. In the disclaimer's wording, the output does NOT constitute a "Substitute for professional biostatistician review" or a "Substitute for FDA Pre-Submission meeting".